A support technician's runbook told users with a crashing app to open the troubleshooting report and click the button that sends it off. A user wrote back to say that no such button existed.

The runbook was out of date. In third-party (3P) deployments, Claude Desktop v4.16336.0 (2026-11-03) removed the Send to Anthropic button from the diagnostic report. The report itself is still available, and sharing it now goes through a file.

The updated instruction is to open Help > Troubleshooting > Generate Diagnostic Report and export the report to a file. The user then shares that file, for example with the technician handling the ticket. Any help article for these deployments that mentions Send to Anthropic should be rewritten around the export.